A prompt that says something like "keep every sentence under a fixed number of words" sets a hard limit on sentence length. Such a rule can produce clipped, choppy prose on Claude Fable 5.2. The reason is that this model follows style rules closely. Before reusing prompts and harnesses written for earlier models, check them for strict length limits and read a sample of Claude Fable 5.2's output.